**When a key is confined to its own organization**

A key such as a `read:plugins` Admin API key gets a 404 from `GET /v1/organizations/plugins/{plugin_id}/installation_settings` in the Claude API's Plugins API (Claude Enterprise) if it asks for an organization other than its own. The exception covers keys scoped `read:org_audit` or `read:compliance_org_data` that were created for all linked organizations of a parent. A separate rule covers keys that lack an organization of their own: they have to name one on every request. Both rules concern the `organization_id` query parameter of List Plugin Installation Settings.